**Limits on another organization's server-managed settings from Claude Code 2.1.337**

An organization's server-managed settings can apply in full on a computer running a Claude Code version before 2.1.337, yet be limited on the same computer with 2.1.337 or later. This happens where the computer's managed settings hold a list of organization IDs and that organization is absent from it. The list is `allowedAdminConsoleOrgUUIDs`, which admins use to make a computer follow the Enterprise Admin Console when developers need an API key.